A manufacturing firm's network blocks all outbound traffic by default. An engineer preparing to connect a machine-status MCP server to Claude Platform has to file a firewall ticket and wants to get the ports right on the first attempt.

A host running MCP tunnels for Claude Platform (research preview) with Docker Compose needs outbound connectivity to two destinations. The first is `api.anthropic.com` on port 443 over TCP. The second is the tunnel edge on port 7844, over both TCP and UDP, so the ticket should list both protocols for that port.

Reachability on the inside counts as well. At least one MCP server must be running, and the host must be able to reach it at the address configured under `routes` in the proxy config. That setting maps a subdomain to an upstream URL, for example `echo: http://hello-mcp:9000`.